Priya runs the support agents for a small furniture retailer on Amazon Bedrock. One of the agents keeps notes in a memory store, and she wants to see the recorded versions of those notes, though she has no ID for any particular one.

The beta Claude API reference for Amazon Bedrock gives an operation for this called List Memory Versions. It is a GET request on the memory store's `memory_versions` path:

```
GET /anthropic/v1/memory_stores/{memory_store_id}/memory_versions
```

Priya replaces `{memory_store_id}` with the ID of the store her agent uses. The path has no other placeholder, so the store's ID is the only identifier she puts in it. The paths for retrieving or redacting a single version also need a `{memory_version_id}`, which is why listing suits someone who knows only the store.